A student on a small laptop finds that a study-timer plugin fills several rows just above where she types in Claude Code. She likes the plugin and doesn't want to uninstall it to get the space back.

Those rows are the band, the area above the prompt where a mod (a plugin that draws its own interface) can draw. In the terminal, while a mod draws there, she can collapse the band to one row in either of two ways:

- Click the `[-]` mark that Claude Code draws at the right end of the expanded band's first row. Clicking it needs fullscreen rendering.
- Press Ctrl+X then Ctrl+A, which works whether the prompt, the band, or a pane has keyboard focus.

If that sequence is awkward on her keyboard, she can bind other keys through the `abovePrompt:toggle` action.